"We run five agents at the same time now, so why do our reports take longer than before?" A product lead at a market research firm put that question to his developers. Anthropic addresses it in its January 23, 2026 article "Building multi-agent systems: When and how to use them": the primary benefit of parallelization is thoroughness, not speed.

Running agents in parallel does finish faster than doing all of that same work sequentially. A multi-agent system, however, performs much more total computation, so it often takes longer overall than a single agent would, and it uses more tokens. What the firm gains is coverage. When the job involves a large information space or many angles of a complex question, parallel agents cover more ground than one agent working within its context limits, and the results are more comprehensive.